**Why is output_tokens so much bigger than the text I got back?**

*Short thinking summary, medium-length answer, yet `response.usage.output_tokens` is way higher than both. I thought I only paid for what's returned.*

You pay for the full thinking. Claude's thinking tokens are billed as output tokens, and the bill covers the complete reasoning rather than the summary you receive with `"display": "summarized"`. Accordingly, `response.usage.output_tokens` counts all of the thinking plus the final answer.

A Claude Cookbook run on Claude Sonnet 5.5 at `"xhigh"` effort shows the gap. Usage reported 1595 output tokens, the final answer was estimated at about 518 tokens, and so roughly 1077 tokens went to thinking. The summary that came back was only 457 characters long. Thinking is billed even under the default `"omitted"` display, where thinking blocks have empty text.